`client.beta().sessions().create(params)` is the Rust SDK method that starts a Claude Managed Agents session. It sits under `client.beta()`, and like the other Managed Agents methods it adds its beta header itself. The argument is a `SessionCreateParams` value. The call is awaited, and the session it yields exposes an `id` field.

```rust
let session = client.beta().sessions().create(params).await?;
println!("{}", session.id);
```